**Choosing which permission mode new Claude Code sessions start in**

When nothing is configured, a new Claude Code session uses the built-in default permission mode of the surface you are working in. To choose the starting mode yourself, add `defaultMode` inside the `permissions` object of a settings file, as in `{"permissions": {"defaultMode": "acceptEdits"}}`. Seven strings are valid: `"manual"`, `"default"`, `"plan"`, `"acceptEdits"`, `"dontAsk"`, `"auto"`, and `"bypassPermissions"`. Each one controls how much Claude Code does before asking for approval. The key's full name is `permissions.defaultMode`.